Local servers on Claude Desktop were the only supported route for using Anthropic's open standard for connecting AI apps to tools and data until May 1, 2025. On that date Anthropic announced Integrations, which lifted the limit. The standard itself had been launched the previous November under the name Model Context Protocol, usually shortened to MCP.